**Allow API keys to perform sensitive actions** is a Claude Console setting found on the Security page at https://platform.claude.com/settings/security. When an admin turns it on, API keys gain the ability to send Admin API requests classed as sensitive actions, which are those that can change who has access, weaken the organization's protections, or move its data. Without it, no type of API key can send them.